Well into a Claude Code session, a mobile app developer dislikes the form checks it produced and also wants to build on code written earlier. Anthropic's agentic coding guide addresses both needs. On feedback, it recommends being specific: "The error handling is too generic—add specific validation for email format and password length" guides better improvements than "fix the validation." On context management, it advises understanding what information Claude Code retains within a session and what needs to be re-stated. Previous work should be referenced explicitly, as in the guide's example: "Using the authentication middleware from earlier, now add role-based permissions." Both tips appear under the guide's advice to prioritize prompt engineering, which it describes as learning to communicate effectively with AI.